**When are Claude user profiles mandatory?**

I thought they were always opt-in.

**Answer:** They are required in some cases. A user profile is a per-customer record on Claude Platform that lets Anthropic separate one end customer's requests from other traffic under your organization. The requirement depends on who a request is for:

- **Customers who get zero data retention (ZDR) from you on certain models:** profiles are required.
- **Customers who use an Anthropic program through your platform,** such as the Cyber Verification Program: profiles are required.
- **Your other end customers:** profiles are required if Anthropic has told you that your platform must use them.
- **Your own usage:** profiles are not needed.

For the ZDR case, your Anthropic account team can tell you whether the models you offer are affected.